**Does trimming my spreadsheet actually make Claude for M365 faster, or is the speed all on Claude's side?**

Trimming helps. Claude for M365 does its work inside your Office app: it sends a step to Office and waits for Office to finish it. Part of the time you spend waiting is therefore the time Excel needs to read, write, or recalculate. Two things shorten that time for each step. One is a smaller used range, meaning the area of a sheet out to its last used cell. The other is lighter formulas, which give Excel fewer cells to recalculate. A lighter file lets Office complete each step sooner, so Claude for M365 can move to the next one sooner.